**What do I actually get back from the Zoom plugin's plan-zoom-integration skill?**

You get a build plan with five parts. The plan-zoom-integration skill, in the partner-built Zoom plugin of Anthropic's knowledge-work-plugins repository, defines its output as follows:

- an architecture summary
- the Zoom products and APIs required
- an auth and scope checklist
- delivery phases
- risks, open questions, and the immediate next action

The delivery phases follow the skill's breakdown into prototype, core integration, reliability, and launch. The last item bundles three things, so the plan states what could go wrong, what is still undecided, and what to do first.